When an asynchronous MCP task is blocked until the client answers something, one poll shows the client every request that stands in the way. The server is required (MUST) to list the complete set of unfulfilled server-to-client requests in its `tasks/get` reply, alongside the status `input_required`. The list lives in the `inputRequests` field, whose shape comes from the Multi Round-Trip Requests proposal, SEP-2322. This rule belongs to SEP-2663, the Tasks Extension proposal for the Model Context Protocol dated 2026-04-27, which documents the accepted design and yields to the current specification.